**tres-asset-balance-validation**

`tres-asset-balance-validation` is a skill in the TRES Finance Plugin for Claude Code. It validates the wallet balances held in TRES Finance against DeBank and then generates a discrepancy report. According to the plugin's marketplace listing, the skill should be used whenever a user asks to validate, verify, cross-check or audit their TRES balances.